**Comment-related save refusals are deliberate**

The comment-related save refusals on the Security posture page in claude.ai are intentional. They exist because saving an attestation might delete a comment that is hidden from the member saving. Selecting another value and renewing with the same value are refused in the same way. After a refusal, the attestation is exactly as it was, and the Activity Feed holds no activity for the attempt.